Discussion of a Model Context Protocol (MCP) proposal, or SEP, gathers in one pull request thread, and PR labels paired with the file's status help people find it. The proposal is versioned alongside the MCP specification, so Git supplies its history, search and review tools. These are the benefits that SEP-1850, accepted on 2025-11-28, listed for its file-based workflow, the PR-Based SEP Workflow that took over from the GitHub Issues process.